A ticketing company for live events moved its self-hosted Claude Managed Agents server over to an in-house service that decides who may do what. A week later, someone noticed that the morning venue digest had not arrived for days. Nothing had alerted anyone.

The switch caused the silence. The digest was a scheduled deployment, which is an agent that the server runs at set times. When a company's own authorization service replaces the built-in roles on a self-hosted Claude Managed Agents server, scheduled deployments aren't available. Ones that already exist stop running, and no alert is raised.

To keep the custom authorization service and still get the digest, the team moves the timing outside the server. A scheduler such as cron starts each session at the desired time. Any team planning the same switch can set up those cron jobs beforehand, since its existing schedules will stop quietly.